# Four Companies Compared: Results Cited in Anthropic's Article on Enterprise Agents

Anthropic's December 9, 2025 article "How enterprises are building AI agents in 2026" illustrates its survey data with four companies. It observes that the organizations seeing results treat AI agents as a core part of their infrastructure rather than as experiments. All results below are as Anthropic reports them.

| Company | Field | Application | Reported result |
|---|---|---|---|
| Thomson Reuters | Legal | CoCounsel, its AI legal platform, powered by Claude | Lawyers reach 150 years of case law and 3,000 domain experts in minutes |
| eSentire | Cybersecurity | Expert threat analysis | Cut from 5 hours to 7 minutes; aligned with senior security experts 95% of the time |
| Doctolib | Healthcare | Claude Code across the entire engineering team | Legacy testing infrastructure replaced in hours instead of weeks; features shipped 40% faster |
| L'Oréal | Retail sector | Conversational analytics | 99.9% accuracy; 44,000 monthly users query data directly |

Three of the four cases involve time. Lawyers using CoCounsel once spent hours searching documents manually, eSentire's analysis dropped from hours to minutes, and Doctolib's testing replacement took hours where weeks would have been needed.

Two cases report a quality measure. For eSentire it is agreement between AI-driven analysis and the company's own senior experts, while for L'Oréal it is accuracy on conversational analytics. These measure different things, so 95% and 99.9% should not be ranked against each other.

L'Oréal's case also concerns access: its users ask questions of the data themselves instead of waiting for custom dashboards.